Roughly 30% of verification cost on clear cases is the saving that Anthropic's math-olympiad skill claims for not running verifiers whose verdicts can no longer matter. Once the vote on a proof is settled, for instance when the two dissents needed to refute it are already in, no more verifiers are launched. Within the skill, which is published in the claude-plugins-official repository, this rule is known as the pigeonhole exit.